Before committing, Fatima, a mobile developer, wants a thorough look at her changes from several angles. She would like one short command for it, and she wouldn't mind if it also ran when she forgot.

Anthropic's April 7, 2026 Claude Code subagents guide gives an example that does this: a deep-review skill for comprehensive code review. A skill is a reusable workflow loaded on demand, and subagents are isolated Claude instances with their own context windows. In the example, typing `/deep-review` triggers a three-part subagent analysis on demand. The skill's description mentions reviewing staged changes before commits, so Claude can also reach for it automatically when that context comes up. Fatima gets both routes from one definition: the explicit command and the description match.